**Help desk ticket: a paused agent and two rejected settings**

*System: self-hosted Claude Managed Agents server with risk detection, the feature that reviews agent sessions, emails about high-risk ones, and can pause agents.*

**Wen (requester):** Risk detection paused my agent, and I can't resume it. The alert email also had no link to the console.

**Desk:** Resuming is limited to administrators whenever the pause came from risk detection or from an administrator, so I've assigned that part to Omar. Omar, if the agent's page doesn't show **Resume** for you, risk detection might be off on this server. It's off, for example, when the server uses its own authorization service or is set up for several tenants.

**Omar (administrator):** **Resume** was there, and the agent is resumed. For the missing link, I set `console.url` to `http://agents.example.com:8443/home`. I also changed an address in the email settings to `Agent Desk <desk@example.com>`. The server log now shows settings errors.

**Desk:** The URL has two faults. `console.url is not an https URL` is the message for a scheme like your `http`, and it asks for an `https` address. `console.url carries a path` is the message for the trailing `/home`, since the setting takes the scheme, host, and port and nothing more. Use `https://agents.example.com:8443`.

The address matches `must be one plain email address`. Display names aren't allowed, so write `desk@example.com`, the bare `local@domain` form.

**Omar:** I corrected both values and restarted the server. The errors are gone.

**Desk:** Wen, the next check can pause the agent again if it still meets the automatic pause rule.